The `root-cause-capa` skill in Anthropic's Claude for Manufacturing plugin outputs ranked candidate root causes, a drafted 8D (eight-discipline report) and an evidence appendix, among other items. Each candidate is a chain with For and Against evidence per link plus separate Confirm and Kill tests, and one cheapest discriminating test follows the list. The 8D uses the plant's or customer's controlled template captured during `onboarding` and is never house-styled. The appendix holds the aligned timeline with verified skew and residual uncertainty, the computed SPC (statistical process control) view, the lot analysis, clean checks, checks that could not run, and every source file cited.